# Decision guide: your own marketplace or Anthropic's directory

An author with a finished Claude Code plugin can publish it in two places. Four questions separate them.

**Where do your users look for plugins?** Anthropic's directory, at claude.ai/directory, is the catalog that people browse on claude.ai and in Cowork to add plugins and connectors. A listing there reaches Claude Code users as well. Your own marketplace reaches the people who can get to the repository that holds it.

**How do you want to publish?** Directory submissions go through the developer portal at claude.ai/directory/manage. Your own marketplace has no form to fill in. It is a `.claude-plugin/marketplace.json` file that lists the plugin, and adding it to a git repository publishes the plugin. That repository can be the plugin's own or a different one.

**Is your account allowed to submit?** The directory accepts submissions only from paid claude.ai plans. Team and Enterprise members also need a role that can submit, such as Owner.

**What does the plugin contain?** When the submitting organization isn't Verified, the directory refuses plugins that include certain components. A hook and a local MCP server are two examples. An author in that position has two choices: strip those components out before submitting, or publish through their own marketplace.

Updates differ too. Directory users receive a new version automatically after the version you push is published. For your own marketplace, auto-update is a setting on the user's side that starts out off. Once it is on, it does what `claude plugin update` does, on a delay after the session starts.